**Three capabilities that decided a clinical model choice**

Extracting clinical information accurately, keeping hallucinations to a minimum and making outputs fully traceable to source data were the criteria in one healthcare company's structured comparison of multiple models. Claude was selected on its performance in those areas, and the resulting platform was built with Claude Sonnet 4.5. The company is Qualified Health. Its founder, Justin Norden, limited his claim to the company's own evaluations for this work, where he said Claude was strongest at finding the right clinical signals, avoiding errors and keeping outputs referenceable.